Imagine two Anthropic organizations that are linked to each other in the Verification Portal, and a person who holds a qualifying role in only one. That person doesn't meet the requirement for linking a cloud account, since the role has to be held in every organization linked to theirs. On Claude Team and Claude Enterprise plans, the qualifying role is Owner or Primary Owner. In the Claude Console, it's Admin.